A game studio's tools engineer, Hana, is sure her team once kept agent memory for a title that has since been retired, yet it doesn't show up in her Terraform listing. She suspects it has been deleted.

It may only have been archived. The `anthropic_beta_memory_stores` data source in the Anthropic Terraform provider (public beta) lists memory stores, and it leaves archived stores out unless told otherwise. The optional Boolean argument `include_archived` defaults to `false`. Setting it to `true` includes archived stores in the results alongside the others:

```hcl
data "anthropic_beta_memory_stores" "everything" {
  include_archived = true
}
```

With that change Hana can look through `items` for the missing store. An archived one has a time in its `archived_at` attribute, while a store that hasn't been archived has `null` there.